**Troubleshooting: my organization has no access to Enterprise Frontier Safeguards**

*Symptom.* The Programs page of the Claude Console (`platform.claude.com/settings/programs`) doesn't show **Enterprise Frontier Safeguards** with a **Configure** button, the sign that an organization has access to this beta feature (EFS) on Claude Platform.

*The terms haven't been accepted.* Look for **Accept terms** on the EFS card on the Programs page. If it is absent, sign in to the Verification Portal (`portal.anthropic.com`), select the organization, and click **Accept terms** in the portal.

*The portal card shows Apply.* EFS is open only to eligible organizations, and one that Anthropic hasn't approved must apply first.

*The portal card shows View.* Your company has already submitted an application. Wait for the decision.

*HIPAA readiness is on.* An organization with HIPAA readiness turned on can't get EFS.

*Another access program conflicts.* Some Anthropic access programs can't be combined with EFS, so tell your account team or Anthropic support which programs your organizations use. The Cyber Verification Program is compatible with EFS.

*A linked organization lacks access although it processes no protected health information (PHI).* Click **Change** at the end of the portal's **Enterprise Frontier Safeguards** page and answer the PHI question. Ask your account team if neither **Change** nor the question appears. A company with both a Business Associate Agreement (BAA) and Legacy Zero Data Retention should check the BAA guidance first: its current organization might already hold PHI, so it must not answer **No** for that organization.

*None of these applies, or you can't sign in to the portal.* Ask your Anthropic account team or contact support.